**Q: Study Intervention section in the anthropics/healthcare clinical-trial-protocol skill: what's the breakdown?**

Section 6 (Study Intervention) of the skill's required table of contents has five subsections:

- **6.1 Study Intervention(s) Administration**, covering 6.1.1 Study Intervention Description and 6.1.2 Dosing and Administration.
- **6.2 Preparation/Handling/Storage/Accountability**, covering acquisition and accountability (6.2.1); formulation, appearance, packaging and labeling (6.2.2); product storage and stability (6.2.3); and preparation (6.2.4).
- **6.3 Measures to Minimize Bias: Randomization and Blinding.**
- **6.4 Study Intervention Compliance.**
- **6.5 Concomitant Therapy**, which includes 6.5.1 Rescue Medicine.

Randomization and blinding have their named heading here at 6.3, and rescue medicine is nested under concomitant therapy.